**A 72% saving from two cache breakpoints**

Cost per task dropped from $0.223 USD to $0.062 USD, or 72%, when Anthropic toggled only the prompt caching breakpoints on tau2-bench retail, running Claude Sonnet 5 at default effort. The expensive baseline was the public harness in its shipped form, which resends the full conversation each turn with no caching. The cheaper setup placed a breakpoint on the latest message and another on the system prompt, an arrangement that came from an earlier run of the `cost-optimize` command.